After you create an agent or another resource on a self-hosted Claude Managed Agents server, you won't find it by signing in to the Claude Console. That absence is expected behavior for resources kept in a self-hosted server's own database. The place to look at them is the console on your own server.